**Q: Our mentions shot up out of nowhere and I have no idea why. I think Claude can help trace the reason if the Brand24 app is added. Is that correct?**

That's correct, according to the Brand24 listing in the Claude marketplace. One of its example prompts fits this case exactly: "What caused this spike in mentions?" The listing says that asking this helps you quickly identify the events behind sudden increases in visibility. The Brand24 app supplies Claude with social listening insights from your Brand24 data, and the answer about the spike is based on that data.